`betas` is an optional argument of the `anthropic_beta_tunnel_certificates` data source in the Anthropic Terraform provider. It takes a list of strings, and each string is sent as a value in the `anthropic-beta` header. These values are additions. The data source always sends `mcp-tunnels-2026-06-22` in that header, and the values in the provider's own `betas` are sent as well.

```hcl
data "anthropic_beta_tunnel_certificates" "example" {
  tunnel_id = "tnl_..."
  betas     = ["..."]
}
```